# The status-report skill in Anthropic's Operations plugin

Anthropic's GitHub repository anthropics/knowledge-work-plugins contains an Operations plugin, and one of its skills is status-report, invoked as `/status-report`. The skill generates a polished status report for leadership or stakeholders, covering KPIs (key performance indicators), risks and action items.

The skill's description names four situations it is meant for. The first is writing a weekly or monthly update for leadership. The second is summarizing the health of a project with a green, yellow or red status. The third is surfacing risks and decisions that need attention from stakeholders. The fourth is turning a pile of project tracker activity into a readable narrative.

Output follows a Markdown template. It begins with a title that names the project or team and the period, followed by a line for author and date:

```markdown
## Status Report: [Project/Team] — [Period]
**Author:** [Name] | **Date:** [Date]
```

Eight sections come after the title, in this order:

1. Executive Summary
2. Overall Status
3. Key Metrics
4. Accomplishments This Period
5. In Progress
6. Risks and Issues
7. Decisions Needed
8. Next Period Priorities

The first two sections carry the overall picture. The Executive Summary is an overview of 3-4 sentences that says what is on track, what needs attention and what the key wins were. The Overall Status then reduces the period to one of three ratings: green for On Track, yellow for At Risk, or red for Off Track. In the template, that heading lists all three options:

```markdown
### Overall Status: 🟢 On Track / 🟡 At Risk / 🔴 Off Track
```